Anthropic can add delete markers under `slab/`, `media/`, and `slab-manifest/` in your customer-owned storage bucket on Amazon S3 (part of the Enterprise Frontier Safeguards beta) through an IAM role that never removes an object version. That role also reads and writes objects under those three prefixes, lists them along with `inventory/`, and reads both the inventory reports there and the bucket's configuration. It can list unfinished multipart uploads across the whole bucket, and it uses your KMS key through `kms:GenerateDataKey` and `kms:Decrypt`. Its name ends in `maintenance`.